**Q: Seeing `WaitForMcpServers` in Claude Code instead of `ToolSearch`. Why?**

Your configuration runs without tool search. Both tools can hold Claude until an MCP (Model Context Protocol) server finishes connecting: with tool search, which is the default, the wait sits inside `ToolSearch`, and without it Claude calls `WaitForMcpServers`.

Configurations without tool search include these two:

- `ENABLE_TOOL_SEARCH=false` is set.
- You use a model earlier than Claude Opus 4.5, Claude Sonnet 4.5, and Claude Haiku 4.5 on Google Cloud's Agent Platform.

The list isn't exhaustive. If you route requests through an LLM gateway with `ANTHROPIC_BASE_URL`, tool search through a gateway has separate guidance of its own.